**I gave one group an extra plugin marketplace in our Claude Desktop config JSON, and now that group lost the company-wide ones. How do I give them both?**

Replacement is the default. In the Claude Desktop configuration that the Admin API reads and writes, a `plugins.marketplaces` list inside the `config` of a `group_settings` entry takes the place of the organization-wide list for that group. To combine the lists, add the optional `adds` field to that group's entry, next to its `group_id` and `config`:

```json
"adds": ["plugins.marketplaces"]
```

With `adds` set this way, the group gets the marketplaces from both the organization-wide list and its own list. Send the change as part of a full write containing `config`, `status`, and `group_settings`.